**A consultancy wants backing for its AI work**

Priya runs a forty-person IT consultancy. Her clients keep asking for help adopting AI, and she wants to build that into a proper line of business. Her team needs to learn the technology, have somewhere to turn with technical problems, and ideally share the cost of getting started.

Anthropic's program for organizations in her position is the Claude Partner Network. It is meant for partners building an enterprise AI practice, and it offers three kinds of backing: training, technical support, and co-investment. Those three line up with what Priya's firm is missing.

Organizations join the Claude Partner Network by applying. Priya's next step is to go to claude.com/partners, find "Join the network," and submit an application for her firm.